Cost tracking in the Claude Agent SDK gives per-session accounting of both tokens and cost. The session-level view is useful in a hosted deployment because Anthropic token cost typically exceeds container infrastructure cost by an order of magnitude or more. A minimally provisioned container runs roughly $0.05 per hour, whereas one long agent session can spend dollars in tokens.